**When Claude Desktop ignores an encrypted SSH key**

If Claude Desktop passes over a key file that the host's `~/.ssh/config` entry names and the file has a passphrase, two fixes exist: put that key in the SSH agent, or switch to a key with no encryption. Skipping passphrase-protected identity files is the behavior of the built-in SSH client. A passphrase request that appears once the host's key is verified comes from a connection made with the device's OpenSSH client, although the Microsoft Store app can't show that request.